**Suppose our customer-managed encryption key becomes unusable for a while. What does my Compliance API session export job see?**

It sees a split result. Listing local sessions (the ones on users' machines) keeps working, so session metadata still comes back. The messages endpoint is the part that changes: while the key cannot be used, it returns 503 Service Unavailable in place of transcript content.

A session appearing in the list is therefore no proof that its transcript is readable at that moment, and your job should handle a 503 from the messages endpoint. When the key is usable, organizations with customer-managed encryption keys receive local session transcripts as usual.